**Values of `precompute_reuse` in Claude Code telemetry**

`precompute_reuse`, on Claude Code's `claude_code.compaction` OpenTelemetry event, reports whether a compaction reused the summary that auto-compaction prepared in the background. It takes these values:

* `"hit"`: the prepared summary was reused
* `"miss_custom_instructions"`, `"miss_hook"`, `"miss_not_ready"`: a fresh summary was computed instead, and the value gives the reason

The attribute is set only for `"manual"` compactions and for `"auto"` idle compactions in an interactive terminal session.